Three generations of Claude Opus serve a newsroom's story-research desk: Claude Opus 5.6 for new projects, Claude Opus 5.5 for most reporters, and Claude Opus 5 for one older workflow. Some threads arrive from a wire partner's account with Claude's earlier reasoning, called thinking blocks, still attached. The developer plans to send those threads to the oldest model, hoping that this shields them from trouble with the partner's account.

That routing doesn't avoid the rule. If the account that produced a thinking block is no longer in good standing, the API can drop the block, and among Claude Opus models this applies to requests to Claude Opus 5.6, Claude Opus 5.5 and Claude Opus 5 alike. Claude Opus 5 is covered even though it isn't among the models with preserved thinking. On all three, the request succeeds and the model responds without the dropped block's reasoning.